The renewal risk audit prompt for Claude Cowork reads:

```
Audit my Q3 renewal book. For every account renewing in the next 90 days, score renewal risk red/yellow/green based on product-usage trend, recent sentiment, and open exec commitments. Explain the signal that drove each score, and publish it as an artifact I can share with leadership.
```

Naming the three inputs keeps each score explainable. Requesting the reason behind every score means a red account arrives with why it is at risk, which is something a team can act on.